Suppose a TypeScript service passes `multiagent: { type: "multiagent_20261001", workflows: { type: "enabled" } }` to `client.beta.agents.create()` and its SDK release has no type for that block. The order of fixes for Claude Managed Agents (beta) is set. Move to the SDK release that adds dynamic workflows. If that upgrade is declined or no typed release exists yet, send the request outside the SDK and record that an upgrade is still due. Forcing the old SDK to accept the block or the `workflow_run.*` events by casting, or by silencing the type checker, is not an option. The fallback tools are cURL and `ant`.